**Q: Which ratios does the comps-analysis skill always compute, and which are optional?**

Gross Margin and EBITDA Margin are always calculated. FCF (free cash flow) Margin, Net Margin and Rule of 40 are included if relevant. The comps-analysis skill in Anthropic's anthropics/financial-services repository shows them as formulas, using row 7 as its example:

```excel
// Core ratios - these are always calculated
Gross Margin (F7): =E7/C7
EBITDA Margin (H7): =G7/C7

// Optional ratios - include if relevant
FCF Margin: =[FCF]/[Revenue]
Net Margin: =[Net Income]/[Revenue]
Rule of 40: =[Growth %]+[FCF Margin %]
```

The skill also gives Claude a "Golden Rule" to keep ratios simple: every ratio should be something divided by revenue, or something divided by another value from the same sheet.